**I've been hunting through my Google Cloud project for a token-issuing feature to turn on for Claude API federation. What am I missing?**

There is no such feature to find. Google automatically issues identity tokens to any workload that has a service account attached, so for Claude API Workload Identity Federation the only Google-side job is attaching the right account. How you attach it depends on the platform.

On Cloud Run, Cloud Functions, App Engine and Compute Engine (GCE), attach a dedicated service account directly to the service or instance. For Cloud Run:

```bash
gcloud run deploy my-service \
  --service-account inference-worker@my-project.iam.gserviceaccount.com
```

On Google Kubernetes Engine (GKE), enable Workload Identity on the cluster and bind the Kubernetes service account to the Google one with the `iam.gke.io/gcp-service-account` annotation.